Handling an applicant surge, reconciling operations data and building MVP (minimum viable product) apps in days were all jobs taken on by people outside engineering at one voice AI company. Recruiting turned to Claude Code for the surge, while other non-engineers stood up the reconciliation tools and apps. Anthropic reported these uses in its customer case study of Deepgram.